**After a failed code exchange with Claude Platform OAuth, which errors mean the authorization code is gone?**

Two failures at the token endpoint use up the code in Claude Platform OAuth, which is in beta:

- `invalid_grant` caused by a mismatch, where the `redirect_uri` or the PKCE `code_verifier` you sent doesn't match the code.
- `invalid_scope` caused by the `billing:attribution` scope having been removed from your app.

After either one, correcting the request and resending the same code won't work, because authorization codes are single use.

`unauthorized_client` behaves differently. It means your app isn't set up for the request, and it uses up no code and revokes no refresh token. An authorization code still lasts only 5 minutes, so it can expire while you sort out the app's setup.